`BetaGoogleManagedBucketReference` identifies a storage bucket in the Claude API's beta Google-managed data controls, which hold a user profile's settings for Claude on Google Cloud's Agent Platform. It has two fields, both strings. `bucket_name` is the bucket's Cloud Storage name. `project_number` is the number of the Google Cloud project that holds the bucket, written in decimal. These objects are the values of the `buckets` map in the `storage` control, one per region code.